The booking agent for a tour company reserves seats by calling tools. Its developer wrote branches for the stop reasons he knew, and anything else falls through to the code that makes reservations. He worries about a turn that ends in a way his list does not cover.

A manual streaming tool loop in the Anthropic Python SDK avoids this by allowing execution for one value only. Tools run when `response.stop_reason == "tool_use"`. If `tool_use` blocks are present under any other unhandled stop reason, the loop raises an error that names it:

```python
# reached only when tool_use blocks are present
if response.stop_reason == "max_tokens":
    raise RuntimeError("tool input truncated; retry with a higher max_tokens")
if response.stop_reason != "tool_use":
    raise RuntimeError(f"stopped early: {response.stop_reason}")
```

This gate comes after the branches for `"pause_turn"`, `"schema_enforcement_failed"`, `"end_turn"` and `"refusal"`, and directly before tool execution. An unexpected Claude API stop then shows up as an error and creates no reservation.